Skill and plugin scanning on Claude Enterprise plans searches third-party skills and plugins for malicious content, meaning items built to misuse the access they're given. It won't catch a skill that behaves in ways the user didn't intend without being malicious. Such a skill can get through the scan and still act differently from what the person who installed it wanted.